**Site permission card in Claude Desktop's Browser pane**

The site permission card asks for your decision before Claude uses an external site that you haven't approved in the Browser pane of Claude Desktop's Code tab. It appears outside Auto and Bypass permissions modes. The card has a **Deny** option and up to two allow options, drawn from **Allow once**, **Allow for this session**, and **Always allow**. Approving one site doesn't cover another, since each site needs its own approval. Your local dev servers and project files need none.